**Code review: tool names in a Python Agent SDK configuration**

The change under review configures an agent that works with resources from MCP servers and runs on Claude Code v2.1.277 or later.

```python
options = ClaudeAgentOptions(
    allowed_tools=["ListMcpResources", "ReadMcpResource", "KillBash"],
    disallowed_tools=["TaskOutput"],
)
```

**`ListMcpResources`: change required.** The built-in tool that lists MCP resources is called `ListMcpResourcesTool`, with the suffix. It accepts one optional input, `server` (`str | None`), which filters the listed resources by server name.

**`ReadMcpResource`: change required.** The suffix is missing here too, and the tool name is `ReadMcpResourceTool`. A call to it supplies two strings, the MCP server name in `server` and the URI of the resource to read in `uri`.

**`KillBash`: acceptable.** This is one of two former names of `TaskStop`, the tool that stops a background task, and the other is `KillShell`. The `tools`, `allowed_tools`, and `disallowed_tools` options still accept both, as do permission rules and hook matchers. The current name is easier for a new reader to look up, so the revision below uses it.

**`TaskOutput`: remove.** This tool retrieved the output of background tasks until Claude Code v2.1.277 removed it. An entry in `disallowed_tools` that names `TaskOutput` or its alias `BashOutput` is skipped without a warning, and a deny rule with either name is treated the same way. Leaving it in suggests a restriction that isn't in force.

Suggested revision:

```python
options = ClaudeAgentOptions(
    allowed_tools=["ListMcpResourcesTool", "ReadMcpResourceTool", "TaskStop"],
)
```